Whether a person can bring another AI provider's memories into Claude depends on plan, platform, and memory version. Free, Pro, Max, Ultra, Team, and Enterprise subscribers can all do it, working on the web or in Claude Desktop. Members of an Enterprise organization still on the legacy (older) memory experience are currently left out. For everyone else on those plans, the capability goes by the name memory import and remains experimental.